**Claude Science desktop app: closure and saved work**

The Claude Science desktop app has closed, and Claude Science is now in Claude. Access to the standalone app ended on December 16, 2026, except for Enterprise, where it ended on January 8, 2027. The closure doesn't delete saved work, but nothing is carried over automatically either. Anyone who wants earlier Claude Science work inside Claude has to add it at claude.ai/move-claude-science.